A federation rule from one organization cannot be enabled for a workspace in another organization through the Claude API. Ownership is required on both sides: the caller's organization has to own the workload identity federation rule and also the workspace. This constraint belongs to Add Federation Rule Workspace, the beta endpoint that is called with `POST /v1/organizations/federation_rules/{federation_rule_id}/workspaces` and links a rule to a workspace.